The amnesiac baseline in the "Agents that remember" workshop is shown with two Managed Agents sessions that share one agent and one environment but have no memory store. Session A, titled "Write test (no memory)", is given sample information about attending a talk, along with a link to notes at https://example.com/notes/cma. Session B, titled "Recall test (no memory)", is then asked what was announced and for the notes link, and the agent has no idea.